A translation agency already protects its Claude data with an RSA key in its Azure vault. An engineer hears that Anthropic prefers AES and plans a shortcut: rerun the key creation command under the same name with an AES type.

That plan should be dropped. With customer-managed encryption keys (CMEK) on Azure Key Vault, moving an existing key to AES isn't currently supported. If an RSA key is already in use for CMEK, don't add an AES version to it. The shortcut would do exactly that, because running `az keyvault key create` with a name already in the vault adds a new version to the existing key.

Anthropic's strong recommendation of 256-bit AES applies to new keys. RSA keys of 3072 bits or larger are also supported, so the agency can leave its key as RSA.